Two founders of a tutoring startup have moved out of a shared workspace and into their own office. Their product calls the Claude API through a self-serve account in usage tier 2, and Lucía, who handles the finances, wants the account to show the new office.

On self-serve Claude API accounts (usage tiers 1-4), the billing address is tied to the payment method, so Lucía changes the address by updating the payment method:

1. Open the Claude Console.
2. Go to Settings > Billing.
3. Click the pencil icon to the right of the current card number and update the payment method.

The address should represent the primary place of business receiving the product, because taxes on Claude purchases are calculated from it. Had the startup needed an address different from the card's, Lucía would have had to contact Anthropic's Support team with verifying documentation.